**Q: The Claude Office add-in has two `permission_mode` slugs in `access_policies`. What's the difference, and where do users land when I deny them?**

`permission_mode.accept_all_edits` gates two modes, "Accept all edits" and "Skip all permissions". When it is denied, users in either mode go back to "Ask before edits". Their "Always allow" choices for connectors (MCP) are unaffected.

`permission_mode.dangerously_always_allow` is narrower. It gates the "Dangerously always allow" button and the "Skip all permissions" mode that the button switches to. Users in that mode move to "Accept all edits", or to "Ask before edits" if `permission_mode.accept_all_edits` is denied too. This statement denies both:

```json
{ "effect": "deny", "action": ["permission_mode.accept_all_edits", "permission_mode.dangerously_always_allow"] }
```